Slow tool first, quick tool second, wait tool last: that order describes what Anthropic's example loop for async tools offers Claude through the Messages API. The slow one is the custom tool `run_tests`, and the quick one is the custom tool `list_packages`. Closing out the three entries is the wait tool, written in Python like this:

```python
MAX_WAIT_SECONDS = 600

{"type": "wait_20261101", "name": "wait", "max_wait_seconds": MAX_WAIT_SECONDS}
```

All three belong to the program's `tools` list.